A property-maintenance app is about to let tenants report repairs to an agent. The prototype is a shell loop, and the backlog now asks for surviving network drops, never showing a reply twice, and responding when the agent calls the app's own work-order tool.

That list marks the limit of the `ant` CLI's stream-and-send loop, which opens `ant beta:sessions:events stream`, sends a message with `ant beta:sessions:events send`, and reads events until the Managed Agents session goes idle or terminates. The loop suits demos and interactive exploration. Application code belongs in the SDK when it needs to reconnect after drops, dedup against `events.list`, or react to `agent.tool_use` and `agent.custom_tool_use` events. There the typical calls are `sessions.create()`, `events.stream()` and `events.send()`.

Both routes hit the same Claude API. The team can keep `ant` for defining agents and environments, and let the SDK drive a session per repair report.